Mei, a data analyst, pasted a messy half-finished query into a Slack thread with Claude, got it fixed, and then deleted her messages to tidy the channel. She wonders whether the exchange now exists anywhere at all.

It does. Claude Tag, the product that runs Claude in Slack channels, handles threaded work in a session, and Anthropic keeps a transcript of each session. Everything Claude read and said in the thread is stored in that transcript on Anthropic's side, which is what lets the session pick up where it left off when someone replies, for as long as the session is kept. Deleting messages or the whole thread in Slack doesn't remove them from the transcript. If Mei's organization is on the Enterprise plan with the Compliance API enabled, it can read session transcripts through that API.